A backend developer could open a colleague's code-scanning project last week, and today it is out of reach. He asks the administrator whether someone made it private.

The administrator can check the Compliance API activity feed, which records sharing changes on Claude Code Security scan projects:

```
GET /v1/compliance/activities?activity_types[]=claude_code_security_scan_project_visibility_updated
```

Each result is a `ClaudeCodeSecurityScanProjectVisibilityUpdated` object, written when a project was shared with the organization or made private. `scan_project_id` identifies the project, `actor` identifies who acted, and `action` is `"shared"`, `"unshared"` or `"unspecified"`. An `"unshared"` entry for that project would confirm the developer's guess. The optional `access_via` field shows how the actor was authorized to make the change, for instance `"owner"` or `"organization_admin"`, and it may be missing or null.